**Q: One of my contractors appears as "John Smith" in QuickBooks and "John A. Smith" in PayPal. Will the tax skill combine them into one person?**

Not automatically. The tax-season-organizer skill in Anthropic's small-business plugin tells Claude to combine payments across the connected systems and sum them by payee, whether that payee is an individual or a business entity. Your case is the very example it uses: the same name with and without a middle initial counts as a likely duplicate. One of its guardrails says not to merge payees automatically, so Claude flags the two records for human review and leaves the decision about whether they are the same person to a human.